Tracking slow tool calls for Claude in Python takes something to run the work, a record of unfinished calls, the name of each package under test, and a signal for stopping. The name matters because it goes into the result if the call fails or gets stopped. Anthropic's async tool loop example for the Messages API fills these roles with `executor`, the dicts `running` and `packages` (each looked up by `tool_use_id`), and `stop`.

```python
import threading
from concurrent import futures

executor = futures.ThreadPoolExecutor()
running: dict[str, futures.Future[str]] = {}
packages: dict[str, str] = {}
stop = threading.Event()
```